A solo developer sells a résumé-polishing web app and keeps his product work in PostHog. To follow what the Claude-powered rewrite button costs in tokens, he maintains a side table and updates it after every Messages API call.

The side table can go. PostHog, an all-in-one platform for building successful products, is one of the partner platforms that accept Claude's OpenTelemetry traces. A trace records one request, and its spans include timing, status and token counts even in the default Metadata only mode.

Both tracing routes report Messages API requests and token usage. He can install the Anthropic SDK and register a tracer provider, or, with Admin permission, add a destination in the Claude Console or Admin API. The second route works on the Claude API, Claude Platform on AWS and Claude Models on Google Cloud (Anthropic managed).